**Q: All outbound traffic here has to pass through a proxy server. How do I get Claude Code to do that?**

Set the `HTTPS_PROXY` or `HTTP_PROXY` environment variable. Claude Code then routes its traffic through that HTTP/HTTPS proxy, a setup known as a corporate proxy. It is the right configuration when an organization requires every outbound connection to go through a proxy server for security monitoring, compliance, or network policy enforcement.

A corporate proxy is separate from an LLM gateway, which handles authentication and routing between Claude Code and the cloud provider and has its own environment variables. To confirm that the proxy setting took effect, run `/status` in Claude Code, which reports the proxy that the session is using.